**Installing the missing iOS simulator runtime by hand**

If you'd like to add the missing simulators yourself, there is a graphical route and a command-line route. In Xcode's settings, you can download the iOS simulator runtime. Alternatively, you can run:

```bash
xcodebuild -downloadPlatform iOS
```

Either one addresses the case where Claude Code Desktop's iOS Simulator pane (macOS, public beta) reports that no simulators were found, which happens when Xcode is installed but lists no iOS simulators.